Parallel analyst sessions can work on 70 GB of SEC EDGAR filings in place when every sandbox mounts the same disk, which is what Archil persistent sandboxes do in the `archil/` variant. Confinement to a filesystem allowlist and six routes on `api.anthropic.com` comes from a `policy.yaml` applied to each NVIDIA OpenShell sandbox in `openshell/`, an all-CLI setup that sends the per-session token to `ant beta:worker run` on stdin so the environment key never leaves the host. Both swap out Docker containers within the `self-hosted-sandboxes/` Claude Managed Agents quickstart.